At a small publishing house, Hannah maintains a LlamaIndex pipeline that answers editors' questions about manuscripts. She would like Claude to write the answers, yet she does not know which class to import or what model string to give it.

LlamaIndex's Anthropic integration, installed as `llama-index-llms-anthropic`, provides an `Anthropic` LLM class. The Claude Cookbook notebook "RouterQuery engine" (March 1, 2024) uses it in Python to make Claude Opus 5.5 the LLM, with the model ID `claude-opus-5-5`:

```python
from llama_index.llms.anthropic import Anthropic
llm = Anthropic(model="claude-opus-5-5")

from llama_index.core import Settings
Settings.llm = llm
```

The import path is `llama_index.llms.anthropic`. The notebook sets the `ANTHROPIC_API_KEY` environment variable beforehand, then assigns the new object to `Settings.llm`. Hannah follows the same steps ahead of the code that builds her indices.